**Q: What should go in a prompt asking a model to find vulnerabilities?**

Anthropic's guide "Using LLMs to secure source code" (May 27, 2026) offers three tips for the discovery phase. First, give the goal and context, the "why" and "what": why you're scanning, what a finding that matters looks like, and which system is scanned. Leave the "how" to the model. Second, if you want focus, try asking for a specific vulnerability class, describing what it does and where it tends to live. Third, define the output as a structured report with predefined fields, such as rationale, finding, impact, and severity, ordered so the model's reasoning builds on each one. Include an escape hatch that lets the model exit early for weak findings.